**We turned on async tools. Does our monitoring need to change?**

*Our dashboard for Claude Managed Agents (beta) has always colored `running` sessions green and ignored them. Is that still safe with async tools?*

It isn't. In a session with async tools, a tool call can be waiting for your answer while the status remains `running`. The same happens when workflow runs are open. A green tile can therefore hide a call that only you can unblock.

Make two changes. First, answer each tool call when its event arrives instead of waiting for the session to go idle. Second, for sessions that use async tools, extend your scheduled check to `running` sessions and look there for calls that wait for your answer, in addition to checking the idle sessions.